**Pre-launch review for our Claude Managed Agents client. The happy path with async tools works. Which things can go wrong that we should have code for?**

Plan for four cases. Async tools (beta) let the agent keep working while its tool calls run, and it makes those calls from short scripts that it writes.

1. A tool result fails to send. After a network error, a 429 or a 5xx status, send it again.
2. The event stream ends early, either by dropping or because the server ended it after several quiet minutes.
3. A model refusal or an error stops the agent while its scripts stay open, which can keep the session `running`.
4. The server closes a tool call, such as at an interrupt, while your code is still running it.